**Connect single sign-on** is a readiness check in Claude for Government that shows in only one place: the Finish step of the tenant setup wizard. Until single sign-on is connected, which the tenant administrator does under **Single sign-on**, only Primary Owners and tenant administrators can sign in, and they do so by emailed link.